**Anatomy of a leaf entry**

Leaf entries are what the Access Transparency transparency log (beta, read through the Claude Compliance API) commits to for each event. Every entry has two parts: a single schema-version byte, then JSON canonicalized under RFC 8785, the JSON Canonicalization Scheme. The JSON holds the fields that belong to that version, with values copied from the event exactly as the Activity Feed serves it. Each leaf version is a fixed list of fields, and every field on the list is marked either required or optional.

```text
entry = version byte || RFC 8785 canonical JSON of that version's fields
```